**Q: I've built plenty of REST clients, so I wired up memory updates on Amazon Bedrock as a PATCH to the memory's URL. That's the right verb, isn't it?**

No, the documented method is POST. The Memories (Amazon Bedrock) beta API defines Update a Memory as a POST request to the path of the individual memory:

```
POST /anthropic/v1/memory_stores/{memory_store_id}/memories/{memory_id}
```

Here `{memory_store_id}` identifies the memory store and `{memory_id}` identifies the memory to update. Create a Memory is also a POST, so the path tells the two apart: an update includes `/{memory_id}` at the end, while a create stops at `/anthropic/v1/memory_stores/{memory_store_id}/memories`.